Switching an Anthropic workspace to another customer-managed encryption key configuration or another user profile is not possible in place with the public beta Anthropic Terraform provider. A plan attempting it fails, and the remedy is to define a second `anthropic_beta_workspace` resource and move to that new workspace. The check can come later when the value is unknown at plan time: the plan goes through, but a differing value makes the apply fail and leaves the workspace unchanged. The two arguments with this behavior are `external_key_id` and `user_profile_id`.